**How quickly do Access Transparency events arrive? Seconds, like a live stream?**

Plan for days. Access Transparency has two event types on the Compliance API Activity Feed: `anthropic_access`, for a human view of your covered content by Anthropic personnel, and `cmek_preserve`, for content that Anthropic preserved beyond the standard retention window. Each is delivered within 2 business days of the access or preservation it records.

Because of that window, do not treat the feed as a real-time alerting channel. An event you read today can describe an access that happened up to 2 business days earlier, and a quiet feed over the past few hours doesn't yet settle whether an access occurred in them.